Two is the default `depth` when fetching what lies below a Confluence page, and values from 1 to 10 are allowed. Going upward gives a chain running from root to parent, without the starting page. For a whole space, `depth` is a word, `all` or `root`. Anthropic's confluence-api skill in claude-tag-plugins maps these three tasks to these v2 endpoints, in order:

```
GET /api/v2/pages/{id}/descendants?depth=10
GET /api/v2/pages/{id}/ancestors
GET /api/v2/spaces/{spaceId}/pages?depth=root
```